`seedance-2.0-i2v` is the slug of Seedance 2.0 Image-to-Video in the QuickDesign skill, part of the anthropics/claude-plugins-community GitHub repository. The skill keeps a model card for it whose front matter reads:

```yaml
slug: seedance-2.0-i2v
category: video_generate
provider: fal | kie
status: niche
```

The model is filed under video generation, is served through fal or kie, and carries the status "niche". In the card's own description, it is "almost never the right pick for UGC", meaning user-generated-content video.